**Q: Our Compliance API feed says the extension directory in Claude Desktop was hidden, but both of our admins swear they never touched the "Show extension directory" switch. How is that possible?**

Two different controls can produce that entry. The update type `claude_desktop_extension_directory_hidden` (`ClaudeDesktopExtensionDirectoryHidden`) in `GET /v1/compliance/activities` records a change to the organization setting that hides the extension directory in members' Claude Desktop apps. The "Show extension directory" switch changes it, and so does the "Block all desktop extensions" option, because that option also hides the directory. Ask whether someone chose "Block all desktop extensions".

For both `current_value` and `previous_value`, true means this setting hides the extension directory, while false or null means it does not.